**`thinking` blocks and `signature` values inside a capture**

A `thinking` block holds Claude's reasoning, and on preserved-thinking models (Claude Fable 5.2, Opus 5.5+ and Sonnet 5.5+ among them) its `signature` records the system prompt, tools, earlier messages and model that produced it. When request bodies are captured to diagnose lost reasoning, the assistant turns must include both the blocks and their signatures exactly as the Claude API returned them. A capture that leaves them out gives the check nothing to verify.